**Readable at first glance**

A long case text or diff shouldn't push everything else off the screen, so a page hand-written for a `claude-api` skill eval or hillclimb collapses anything long by default. The reader also shouldn't have to guess what the page is. One plain sentence explains what is shown, together with when the page was built and, as far as they exist yet, the flow, cases x reps, grader and model. All of this identifying information belongs at the top of the page.